**Q: How does m5-onboard tell which serial port is the M5Stack board?**

In the Detect stage of the m5-onboard skill (from Anthropic's cwc-makers plugin), `detect.py` enumerates the serial ports and keeps only those with a recognized USB vendor ID. The accepted USB-UART bridges are the CH9102 (`0x1A86`), the Silabs CP210x (`0x10C4`) and FTDI (`0x0403`). The ESP32-S3's native USB-JTAG interface (`0x303A`) is accepted too. The script then probes with esptool to confirm the chip.

Port names differ by operating system: `/dev/cu.usbmodem*` on macOS, `/dev/ttyACM*` or `ttyUSB*` on Linux, and `COMx` on Windows. The pyserial library abstracts that difference.